**A message appears where the MCP App view should be**

If Claude displays a message instead of your custom connector's view, one of the embedded-site origins you declared may have been refused. Claude runs its own check on those origins, and refusing a single one keeps the entire view closed, not only the affected `<iframe>`. The remedy is to remove the refused entry from `frameDomains`. A custom connector is a connector that a user adds by URL. Only a limited set of organizations can embed sites through one, and even there not every conversation supports it.